**Troubleshooting: three Claude Code errors that point at a mod**

A mod is code that attaches hooks to events in Claude Code, such as the `prompt.submit` event. The three messages below come from a mod's behavior, and in each case the repair is made in the mod.

**`the hooks worker was lost with <mod>'s <event> hook in flight`**

The message names a mod and the event whose hook was running when the hooks worker was lost. Fix that mod. One possible cause is that the mod crashed the hooks worker, but that is only one cause, so read the mod's hook for the named event before settling on an explanation.

**`dispatches in a row for fills by <mods>`**

Here the message lists the mods that have been filling the prompt box. The limit is eight consecutive fills. Edit the listed mods so that they fill the prompt box no more than eight times in a row.

**`no prompt.submit in flight carries an attachment under that id`**

This one concerns `$.prompt.media`, which a mod calls with an attachment `id`. The call belongs inside a `prompt.submit` hook, and it has to be the hook whose `e.attachments` lists the `id` that you pass. Move the call into that hook and take the `id` from `e.attachments`. For the exact shape of the call, look up `$.prompt.media` in the types for your build of Claude Code.

The CLI, the Desktop app and cloud sessions all wrap the same Claude Code CLI, so these messages and fixes apply on all three.